**Evaluator-optimizer pattern**

The evaluator-optimizer is a common workflow pattern for applications built with Claude, where a workflow means a predetermined series of calls to Claude. It has two roles. The Producer takes input and creates output. The Grader evaluates that output against criteria. Submissions travel from the Producer to the Grader, and feedback travels back, until the Grader accepts the output.